Bringing generative AI into company operations was one of the uses of Claude 2 on Amazon Bedrock that Anthropic reported on August 23, 2023. Amazon Bedrock is a fully managed service that gives API access to foundation models. The business applying Claude 2 this way was a provider of workplace solutions and digital transformation services, which are designed to manage and optimize how information flows across businesses: Ricoh USA.